Haiku 5.5, Sonnet 5.5, and Opus 5.5 are the three models that unified Claude can select on a member's behalf. The selection happens at the start of a new chat: Claude reads the opening message, then sets a model and effort level for the conversation. Members get this behavior through the "auto" option in the model picker, which is the model router, a beta feature for Enterprise plans. Organizations have no way to edit the list of three models, though the list itself may change over time.